On Amazon Bedrock and on Azure-hosted Microsoft Foundry, the Opus models supported for browser and desktop automation with the SDK toolsets end at Claude Opus 5.5. One higher Opus version is listed elsewhere: on Anthropic-hosted Foundry, on both Claude Models on Google Cloud offerings, on Claude Platform on AWS and on the Claude API. A developer using the beta browser and computer use toolsets from the Python or TypeScript SDK needs one of those platforms to run Claude Opus 5.6.